"Why is half of this empty?" asks a developer at a veterinary chain, whose Java tool lists Claude's configuration for each clinic's Slack channel. Most fields come back `null`, although Claude clearly works in those channels.

By default, the Claude Tag API (in beta, and limited to Claude Enterprise organizations) reports only what a channel or workspace stores itself. The `include_inherited` query parameter changes that, and every `GET` request that returns channels or workspaces accepts it. Java and PHP call it `includeInherited`; C# and Go call it `IncludeInherited`.

With `false`, the default, `settings` has `null` wherever nothing is stored at that level. With `true`, `settings` has the values that apply after inheritance from broader levels such as the workspace and the organization's Slack defaults. In that view `enabled` and `guest_policy` are never `null`, though other settings still can be.